Claude Sonnet 4.5 is retired on Anthropic-operated platforms, although Amazon Bedrock's `bedrock-runtime` still serves it. Claude Sonnet 4 (also called 4.0), Claude Sonnet 3.7 and Claude Sonnet 3.5 are retired too, on the Claude API, Claude Platform on AWS, Claude Models on Google Cloud (Anthropic managed) and Microsoft Foundry. Amazon Bedrock and the Google-managed Google Cloud offering set their own schedules. The suggested replacement for all four models is `claude-sonnet-5-6`.